**Preparing a restricted tag key for a new code**

Finance has issued a new code, and the Claude Enterprise tag key `cost_code` (the category that claude.ai projects are labeled by) has `allow_any_value` set to `false`, so it takes only values on its list. The code has to join that list first. Check that it contains no sensitive information, since the whole organization can read tag values. Then send it with the tag key's ID through the beta Admin API, using `project_tag_keys.values.create` in the Python SDK:

```python
import anthropic

client = anthropic.Anthropic()

client.beta.organization.apps.project_tag_keys.values.create(
    "tkey_011CApj74oBi3YEPAowfXi4W",
    value="CC-2075",
)
```